**We want to backfill 2025 artifact numbers. What date format do I send, and can I skip the date to get everything?**

Neither the 2025 backfill nor skipping the date will work. On the Claude API's beta Get Artifact Activity endpoint, `GET /v1/organizations/analytics/artifacts`, the `date` query parameter is required, and it names the single day you want reported. The earliest day it accepts is 2026-01-01, so 2025 is out of range.

The format is YYYY-MM-DD, and the day is a UTC date, which matters if your team thinks in a local time zone. A valid value looks like `date=2026-09-01`. Since each call covers one day, a backfill starting at 2026-01-01 means sending one `date` value per day you need.